**Do existing Claude Enterprise usage and cost integrations keep working?**

Yes. A dashboard or script that pulls organization-wide or per-user usage and cost for a Claude Enterprise organization can go on calling its current endpoints, because support continues even though they carry a legacy label. This covers `user_cost_report`, `user_usage_report`, `cost_report` and `usage_report` in the Claude Enterprise Analytics API. When a team chooses to move, the destinations are `GET /v1/organizations/analytics/usage` and `GET /v1/organizations/analytics/cost`, which together form the beta Usage and Cost Analytics API.